To find out why a video session refuses to join, a developer can log the join errors reported through the toolkit's callbacks. On the token side, the recommended steps are to create the JSON Web Token (JWT) on the server, give it a short time to live (TTL), and look for clock skew. This is the fix prescribed for the Zoom Video SDK UI Toolkit on the "Common Issues" page of the partner-built Zoom plugin for Claude.